**Q: Can you show the recommended layout for declaring a Python dependency inside Agent Skill instructions? Mine reads PDFs.**

Put the install command first and the usage code after it. With the `pypdf` package, the text in `SKILL.md` looks like this:

````markdown
Install required package: `pip install pypdf`

Then use it:
```python
from pypdf import PdfReader
reader = PdfReader("file.pdf")
```
````

This names the exact package, shows how to get it, and shows the import, so nothing rests on an assumption that it is installed. Check where the Skill will run, though. claude.ai can install packages from PyPI, while the Claude API has no network access and no runtime package installation, so verify that the package is available there.